Thomson Reuters CTO Joel Hron argued that governance speeds up an enterprise rollout of Cowork, Anthropic's agentic product for non-technical knowledge work. In his words, "Clear guardrails, approved connectors, and explicit expectations around human validation allow you to move faster, not slower." He also told Anthropic that some of the most important gains come from higher-quality work and from new workflows that were previously impractical.